What exactly should a developer put in the ticket to her administrator? Her fitness studio's class-scheduling tools, running on a first Linux host plus one added host, spent an afternoon signed in to the payroll team's connection before she corrected the setting.

Payroll's Claude Enterprise MCP tunnel is the wrong tunnel here, and an Owner (Owner or Primary Owner) cleans up on its page under **Organization settings > Tunnels** in claude.ai. The ticket lists the tokens that her install and its added host used there, and the certificate authority (CA) with her install's fingerprint. The CA comes off the list if another install on payroll's tunnel, running or stopped, prints the same fingerprint, since revoking it would fail that install's requests immediately. Any token a payroll install still uses is also kept.

For research preview tunnels, the procedure holds on release 3.0.0 or later.